An `http://` route in a Claude Enterprise MCP tunnel leaves the last hop, between the organization's proxy and the MCP server, unencrypted. The proxy decrypts each request from Anthropic before forwarding it along the route, and the tunnel's TLS session ends there. An `https://` route provides encryption past the proxy, and it needs a certificate authority (CA) setting in the proxy settings.